**A pull request that merges after Claude resolves a thread**

Resolving a review thread is ordinary work for Claude during a `/ship` or `/steward` watch in Claude Code, the period in which it keeps tending your pull request. That action, or another like it, can satisfy what the host is waiting for, and the host then performs the merge as soon as reviews and checks permit. If you want to keep the merge from happening this way, switch off the host setting responsible, which is called auto-merge or auto-complete.